**`is_error: true` covers two kinds of browser result**

`is_error: true` appears on two different results when a turn of the Claude API's browser use tool (`browser_toolset_20260801`) goes wrong. On the call that failed, it accompanies a text description of the failure, written by your application. On each later call in the same turn, it accompanies the exact text `Not executed: an earlier action in this turn failed.`, and those later calls are never run. The flag is the same in both cases, and the content tells them apart.